Shapes MCP is the connector that links Claude to an organization's live HR data, and it is offered through the Shapes plugin in the Claude Marketplace. On the subject of setup, the Shapes listing makes two claims in a single sentence: "Connect in minutes, no engineering required." The first concerns how long connecting takes, and the second says that engineering work is not needed.